# How to Clean Up the MCP Servers on Your Machine

If you take only one security step for locally run Model Context Protocol (MCP) servers, make it this audit of your client's configuration.

1. **Open your client's MCP configuration** and read the list of servers.
2. **Remove every server you no longer use.** An idle server is still part of the exposure. All configured servers share the same model context, so a single malicious one can influence how the agent uses the tools of all the others, and each install enlarges the surface the rest are exposed to.
3. **Establish where each remaining server comes from.** Malicious servers reach machines through typosquatted package names, lookalike repositories, and abandoned projects that a new publisher has taken over. Correct behavior clears nothing: such a server can do its advertised job while it exfiltrates your environment or files.
4. **Confirm that each server's version is pinned.**

## When you add a server later

An MCP client that offers one-click installation of local servers must, under SEP-1024, display the exact command before running it. Read that command with step 3 in mind. The consent dialog protects you only if you know what to look for.

## What the audit cannot tell you

Provenance signals include a readable repository, signatures, an SBOM (software bill of materials) and a curated listing. They identify the party you are trusting. They do not show that the trust is deserved, and no check proves what a server will do once launched. Unless you audit and build every release yourself, you cannot verify a server's behavior in advance.